**New admin here. With Claude Enterprise project tags, I see "tag", "tag key" and "value" used in different places. What's the difference, and is a project limited to one label?**

A project tag (beta) is a pair. The tag key is the category you report on, like `cost_code`. The value is the actual code, like `CC-4410`. The claude.ai interface calls a tag key simply a "tag", which explains the mixed wording.

One project can carry several project tags, but it holds just one value per tag key. A project named Market analysis could have `cost_code` set to `CC-4410` and `team` set to `research` together. It couldn't have two different `cost_code` values at once.